A recruiter planning to automate her week must choose between one assistant that does everything and several narrow ones. Shahboz Ibragimov, a business development representative on Anthropic's Japan team, chose several, and explained why in October 2026: a single responsibility keeps each agent easy to reason about and easy to track, especially when something is off.

His fleet on Claude Managed Agents is called the Nakama, "the crew," or more literally the companions you work with. Five agents run on schedules. Furiwake routes inbound leads, Sabaki triages the leads assigned to him, Henji drafts replies to customer emails, Shoudan updates Salesforce opportunity records, and Nokori summarizes meetings and drafts follow-ups. A sixth agent, the coordinator, updates their instructions and the shared knowledge base between runs. He gave the agents Japanese names because they mostly work in Japanese.